**We offer zero data retention to our end customers. The cloud account I want to link to Anthropic has no special retention terms itself, so am I clear to proceed?**

Contact your Anthropic account team first. Offering your end customers zero data retention (ZDR) is enough of a reason by itself, whatever the account's own terms are.

Three data retention situations call for that conversation before you create a linked cloud account, which is an AWS account, Google Cloud project, or Azure subscription you've proved you administer:

- You offer end customers ZDR.
- The account already has ZDR.
- The account already has a data retention exemption.

Setup opens with a step to check for reasons to wait. Do that check up front, because only Anthropic can unlink an account afterward.